**Q: Okay, I've added the anthropics/skills marketplace in Claude Code, and I'd rather pick from menus than type install commands. What do I select?**

After the marketplace has been registered with `/plugin marketplace add anthropics/skills`, installing a specific set of skills in Claude Code takes four selections, in this order:

1. Select `Browse and install plugins`.
2. Select `anthropic-agent-skills`.
3. Select `document-skills` or `example-skills`.
4. Select `Install now`.

The entry in step 2 is named `anthropic-agent-skills` rather than after the GitHub repository's path, so that is the label to look for. Step 3 is where you decide which of the two sets of skills you want.